`scan_unavailable` needs a check before any other action in the Claude Plugins API. It means that a version's content scan could not run, or that results are unavailable at the moment; in the second case every scanned version in the response shows it, even `completed` ones. Read the version again after a few minutes, then list the plugin's versions, and act on any different result. If another scanned version in that list reads something else, this version's scan could not run, so get a new scan. The `ce-plugins-2026-09-01` beta hyphenates the value.